**Did the `Fn::Select` failure leave anything half-built in AWS?**

*Connecting S3 storage for Enterprise Frontier Safeguards. The CloudFormation deploy quit right away and I'm nervous about cleanup.*

Nothing changed, so there's nothing to clean up. When the deploy for EFS customer-owned storage (in beta) stops immediately with an error about `Fn::Select`, the stack's name doesn't match its `RoleDigest` value. Go back to the **Connect storage** dialog in the Claude Console, copy the command, and run it exactly as shown, without edits.

One case needs different handling. If you hit this error while updating an existing stack that has another name, leave that stack as it is and contact your Anthropic account team.